**Q: So I added an MCP server to my Claude Code plugin and wrote a command around it, but the tools just aren't there. I figure capitalization in the tool names can't be the problem. What else should I look at?**

Capitalization can be the problem: tool names are case-sensitive and must match exactly. The plugin-dev toolkit's mcp-integration guide lists that among four checks for unavailable MCP (Model Context Protocol) tools. Confirm that the MCP server is configured correctly. Run `/mcp` to see whether the server is connected; the command also shows the full tool names, which follow the format `mcp__plugin_<plugin-name>_<server-name>__<tool-name>`. Compare those names with the ones in your command. Finally, restart Claude Code after any configuration change.